The Claude Code VS Code extension, which adds a chat panel for talking with Claude inside VS Code, can be extended in three ways. Model Context Protocol (MCP) servers connect Claude to other services, such as external tools, databases, and APIs. Plugins give Claude Code extra features. A Chrome connection lets Claude use the user's own browser. Each has its own dialog or command in the prompt box: `/mcp`, `/plugins`, and `/chrome`.